Raj looks after tooling for a team using Claude Code. He wants a log of when project instruction files reach Claude, and of which agent triggered each logged event. So far he has been guessing from Claude's replies.

Hooks, which run in response to Claude Code events, gained what he needs in version 2.1.69 (March 5, 2026). The new `InstructionsLoaded` hook event fires when CLAUDE.md or `.claude/rules/*.md` files are loaded into context, so Raj attaches his logging to it.

To tell agents apart, hook events also gained two fields: `agent_id`, for subagents, and `agent_type`, for subagents and for `--agent`.

The release also added a `worktree` field to status line hook commands. When running in a `--worktree` session, it carries the name, path, branch and original repo directory, which Raj can show in his status line.